# Decision Guide: Is the Explanatory Output Style Plugin Right for You?

The Explanatory Output Style plugin is one of Anthropic's plugins for Claude Code. Four questions help settle whether to use it and what to do with it afterward.

**Do you want explanations alongside the work?** When enabled, the plugin adds instructions automatically at the start of each session. They encourage Claude to share educational insights about implementation choices, to explain the patterns and decisions in a codebase, and to balance finishing the task with opportunities to learn.

**Do you accept the token cost?** The plugin's additional instructions and output consume tokens. Its README warns against installing it unless you are fine with that cost.

**Is the style you want about software development?** The plugin works through a SessionStart hook, which adds to the default system prompt. Subagents differ in that they change the system prompt. For an output style that involves tasks besides software development, the README says subagents are the better form, not SessionStart hooks.

**Have your needs changed since installing?** The README lists three options:

- Disable the plugin if you want the code to stay installed on your device.
- Uninstall the plugin if you want the code removed from your device.
- Update the plugin if you want to personalize it, which means creating a local copy. As a hint, the README suggests asking Claude to read https://docs.claude.com/en/docs/claude-code/plugins.md and set it up for you.